**Q: I've been setting `resultType: "task"` on everything task-related, including my `tasks/get` replies. That's right, isn't it?**

No. In SEP-2663, the MCP Tasks Extension proposal created 2026-04-27, `resultType: "task"` marks a `CreateTaskResult`, which a server returns in place of a request's standard result to say that the work will run asynchronously. A reply to `tasks/get` is the standard result shape for that method, so its `resultType` MUST be `"complete"`. This holds even when the task's `status` is still `working`. The acknowledgement of `tasks/update` follows the same rule and MUST also use `"complete"`.

```typescript
type GetTaskResult = Result & DetailedTask; // resultType: "complete"
type UpdateTaskResult = Result;             // resultType: "complete"
```

`DetailedTask` is the union of the status-specific task shapes. SEP-2663 records the design as accepted, and the current MCP specification is authoritative.